The body of `POST /v1/agents` is the home of `model`, `system` and `tools` under the Claude Managed Agents beta `managed-agents-2026-04-01`, where all three are top-level fields. A session is able to override them, for that session only, through the `agent_with_overrides` form of its `agent` field. The fields sit in an agent body like this:

```json
{
  "name": "Code Reviewer",
  "model": "claude-opus-5-6",
  "system": "You are a senior code reviewer. Be thorough and constructive.",
  "tools": [
    {
      "type": "agent_toolset_20260401",
      "default_config": { "permission_policy": { "type": "auto" } },
      "configs": [
        { "name": "web_fetch", "enabled": false },
        { "name": "web_search", "enabled": false }
      ]
    }
  ]
}
```